Reading deal data from Zoom IQ involves three APIs: List deals, Get deal information and Get deal activities, each of which also has a deprecated version. Two classic OAuth read scopes cover all of them under the wording "Retrieve ZoomIQ Deal information with activity". In `classic-scopes.md`, the scope list bundled with the Zoom plugin in the anthropics/knowledge-work-plugins repository, those scopes are called `iq_deal:read` and `iq_deal:read:admin`.